**Q: Someone invited @Claude to a channel we never approved. I thought limiting channels made that impossible. Did our setup fail?**

The invitation alone doesn't mean it failed. When Claude Tag, the Claude app that works in Slack, is limited to approved channels (an Enterprise plan setup), any member of the workspace can still invite `@Claude` to a channel that isn't approved. Claude stays silent there, and anyone who @-mentions it gets a notice that Claude is disabled in that channel instead of a reply. If Claude is actually answering, check whether the channel or its workspace has its own **Enable Claude Tag** setting, because that takes precedence over the default on the **Slack** page at `claude.ai/admin-settings/claude-tag`.